Over 50 million developers is the number a Claude plugin marketplace listing gives when it describes the trust placed in the team behind three products: GitKraken Desktop, GitLens and the GitKraken CLI. That same team built the plugin the listing presents, the GitKraken plugin, which connects Claude to a user's Git and project management context.